**Tracking agent handoffs and remote jobs in Claude Science**

How often did a member's Claude Science sessions hand work off to a specialized agent, and how many remote compute jobs did they launch? On Enterprise plans, the Claude Enterprise Admin API answers both through one request:

```
GET /v1/organizations/analytics/users
```

Within `science_metrics`, handoffs (called delegations) are in `delegation_count` and launched jobs are in `remote_compute_job_count`. Counts other than active members, sessions, and skills reflect just the standalone Claude Science app, not use of the Claude Science plugin in Claude.